"Our script always sent a Claude API key. What does it send now?" The question comes from a developer porting a library's interlibrary-loan assistant from the agent service that Anthropic runs to a server in the library's own cloud account.

In self-hosted Claude Managed Agents, the answer is the server API key. It plays the role that a Claude API key plays with the hosted service, which is Managed Agents as Anthropic runs it. The difference is what it opens: it authenticates requests to your own server, and setup generates it. Your applications, the `ant` CLI and the admin CLI hold it.

Your server has the same API as the hosted service, so the SDK works with it, though some features exist only on the hosted service. A Claude API key can still appear in the deployment as the inference credential, which the server holds for its model calls.